**Option D, "Ignore (and preserve)," in the ip-legal cease-desist skill**

"Ignore (and preserve)" is option D for an incoming cease-and-desist letter in the cease-desist skill of Anthropic's ip-legal plugin. According to the skill, it fits when the claim is frivolous, the sender has no apparent capacity to sue, and the deadline has no legal consequence. Silence can be used as non-denial in some contexts, and there is a risk that a filing follows. A legal hold is required regardless, so the next step is to issue the hold and log the demand.